A manufacturer runs a maintenance-manual assistant on Claude in Microsoft Foundry. Its developer has heard that other Claude customers arrange for their prompts not to be stored, and he asks whether the same can be had on Foundry and whether it applies already.

The arrangement he means is legacy zero data retention (Legacy ZDR). Under it, Anthropic does not store customer prompts or responses at rest after the API response is returned, except where needed to comply with law or combat misuse. Anthropic is the data processor for Claude in Microsoft Foundry, and Legacy ZDR is available there with three conditions: the customer must be eligible, the customer must request it, and Anthropic must approve the request. The developer should have his company make the request, and he should not describe the assistant as covered until Anthropic has approved it.